Beatriz is handing her yoga studio over to a new owner and no longer wants her Claude account linked to the studio's QuickBooks company. She'd like to cut the link herself today.

With the Intuit QuickBooks in Claude plugin, users choose what they share with Claude and can disconnect at any time. Beatriz does it in four steps:

1. Go to Plugins at claude.ai/plugins.
2. Find "Intuit QuickBooks."
3. Click the "..." button.
4. Click "Disconnect."

The same steps apply whenever someone needs to disconnect as part of fixing a sign-in or connection problem. If Beatriz also wants to know how Intuit handles her data, Intuit's privacy statement at intuit.com/privacy/statement describes that.